Exact token counts for a dream, the research preview job in Claude Managed Agents that reorganizes an agent's memory store, are kept on the dream resource itself. They are the totals billed at the selected model's standard API token rates. After a cancellation the numbers might keep changing for a few seconds, so a final count means polling until they stabilize. The Python SDK reads one of them like this:

```python
print(client.beta.dreams.retrieve(dream.id).usage.input_tokens)
```

The field is named `usage`, or `Usage` in C# and Go.